A small business owner should get reports that match their own website, but only after agreeing to it. Anthropic's Small Business plugin handles this during onboarding in three steps: take the site's dominant background and accent colors and whatever font-family it declares, present those findings to the owner, and wait for a yes before using them. Without that yes, the extracted look is not applied. The rule is written in the artifact style guide shared across the plugin (`small-business/shared/artifact-style.md`), and the skill that carries it out while reading the website is `smb-onboard`.